With hundreds of allowed SSH hosts, Kenji can't audit each server's AWS profile one by one. He wants a single change so that no new Claude Desktop SSH session on Amazon Bedrock signs in with a profile on a host.

The deployment-wide option is `inferenceBedrockAwsDir`, the key that names the folder holding the AWS files. Kenji sets it to a folder outside the user's home directory and moves the device's AWS files into that folder. Claude Desktop then refuses SSH sessions unless a launcher, a program on the host, starts Claude Code.

He first checks how his users authenticate, because this option doesn't suit a single sign-on profile, which must stay in `~/.aws`. The key belongs where users can't change it, and it can't be counted on to end an engine that is already running.